**Q: Our Zoom Video SDK account is on Annual Prepay Monthly Usage. A colleague told me that puts us on the Pro rate limits, not the higher tier. Is that correct?**

Your colleague is right, according to the rate limiting guide in the Zoom plugin from Anthropic's knowledge-work-plugins repository. Its table for Video SDK accounts maps each plan to one of two sets of API limits, Pro or Business+. Two plans use Pro limits: Annual Prepay Monthly Usage, and Pay As You Go, which the guide marks as deprecated. All other Video SDK plans use Business+ limits.